Shipping to production in five different languages is where Andy Fang said he ended up after an early failure. The DoorDash co-founder and CTO had set out to ship production features with no help from anyone, and the attempt stalled on his local environment, which he could not get the agent to configure correctly. A repeat attempt, which he placed at probably the beginning of 2026, "just worked." The agent in both attempts was Claude Code, and Fang recounted them in Anthropic's Office Hours interview with Boris Cherny.